An administrator of a third-party (3P) Claude Desktop deployment allows plugins to reach a broad range of remote servers, but one retired server falls inside that range and she wants it shut out without rewriting her allow rules.

The setting `deniedPluginMcpServers`, added in Claude Desktop v2.16120.0 on 2026-09-29, does this. It holds URL patterns for remote MCP servers that plugins may not connect in Cowork, Chat and Code sessions. In Code sessions, matching servers from Claude Code's configuration files are blocked too. She adds a pattern for the retired server and leaves `allowedPluginMcpServers`, her allow list, as it is, because a match stays blocked even when the allow list admits it. When `deniedPluginMcpServers` is unset or empty, it blocks none.